**Sending the progress-updates beta on Bedrock and elsewhere**

A developer calling Claude through Amazon Bedrock's bedrock-runtime enables the progress-updates beta in the request body, as an item in the `anthropic_beta` array:

```json
{"anthropic_beta": ["thinking-display-updates-2026-08-18"]}
```

Beta availability also covers Amazon Bedrock, Claude Platform on AWS, Microsoft Foundry, the Claude API, and Claude Models on Google Cloud in both the Anthropic managed and Google managed forms. What these platforms support is the pattern of reminding a quiet agent to send progress updates during long runs of tool calls.